A board-game café's rules-explainer bot keeps its own log of calls to the Claude API, and its developer compares that log each night with the traces in the monitoring database. On some nights the database holds more records than the log, and on others it holds fewer.

Both results are possible with OpenTelemetry export from the Claude API, which emits a span for each model request and each tool use that it runs. Delivery to a destination (the OTLP endpoint and credentials that you register) is at least once, so one span can arrive several times. Delivery is also best effort: a span can be lost before delivery, and the API can't send a lost span again.

To remove the extras, treat the trace ID and span ID together as the unique key and discard repeats. The nightly comparison should tolerate missing spans.